**`McpServerConfig` (Python Agent SDK)**

`McpServerConfig` is the union type that the Python Agent SDK uses for MCP (Model Context Protocol) server configurations. A value of this type is any one of four `TypedDict` shapes: `McpStdioServerConfig` for stdio servers, `McpSSEServerConfig` for SSE servers, `McpHttpServerConfig` for HTTP servers, and `McpSdkServerConfig` for in-process servers.

```python
McpServerConfig = (
    McpStdioServerConfig | McpSSEServerConfig | McpHttpServerConfig | McpSdkServerConfig
)
```